At a board meeting for a crisis line, two members raise objections to bringing in AI. One worries about staff losing jobs; the other worries about a machine talking to someone in danger. RAINN's CTO, William Bondurant, told Anthropic that both concerns are "very real." He pointed to headlines about layoffs and replacing people, and to what he called the documented and dire danger of using AI to replace humans in crisis intervention. As the person who builds the technical infrastructure for RAINN, the Rape, Abuse & Incest National Network, which uses Claude, he said his approach is to keep the framing on automation, not replacement. In his words, "The tech does more so the mission can have more human connection, not less."